A hotel group runs its event-seating planner on Claude Sonnet 5.6, and the developer wants to let half-finished plans travel from headquarters to an independently owned hotel that has its own Claude account. Will Claude's earlier reasoning make the trip?

That depends on how the two accounts relate. Under preserved thinking, which decides whether Claude can reuse the thinking blocks (its reasoning from earlier turns) that your code sends back, six models produce blocks bound to an account: Claude Fable 5.2, Claude Mythos 5.2, Claude Opus 5.6, Claude Sonnet 5.6, Claude Sonnet 5.5 and Claude Haiku 5.5. Their blocks work only in the account that produced them or a linked one.

Before building the handoff, the developer should find out what counts as the account on the platform in use, because the definition differs by platform. From an unlinked account, the API drops the blocks.